When a refused Claude API request moves to another model, its `thinking`, `speed`, `output_config.task_budget` or `output_config.effort` may not be supported there. That model's default then applies silently, unless its entry in `fallbacks` sets a value, which always takes priority. A supported request value is kept when the entry is silent. Only `usage.speed` shows a result, and the other resolved values aren't visible in the response. This resolution order belongs to server-side fallback under the `server-side-fallback-2026-07-01` beta header.